**Renewing an expiring token without a sign-in prompt in Claude Desktop on 3P**

A user of Claude Desktop on 3P can send a turn while the cached inference token is expired or close to expiring, and still face neither a sign-in prompt nor an app relaunch. Before the turn goes out, the app compares the cached credential against its expiry and runs the credential helper (the token-printing executable configured with `inferenceCredentialHelper`) again when needed. This renewal is the per-turn expiry check, and it applies only while the cache time in `inferenceCredentialHelperTtlSec` is above 120 seconds.